On his first day at a game studio, Andre is told to get Claude Code running on his Windows workstation. He installs the Claude desktop app but sees only a row of unlabeled icons and cannot tell where the coding part lives.

The setup has a short sequence. After running the installer, he launches Claude from the Start menu; a macOS user would open it from the Applications folder, and a Linux user (where the app is in beta) from the application launcher. He signs in with his Anthropic account. Claude Code is behind the **Code** tab at the top of the sidebar. When the tabs appear as icons only, hovering over each one reveals its name. A Pro, Max, Ultra, Team, or Enterprise subscription is required.